**After running `/subpoena-triage`, the write-up and the subpoena should end up together in one folder, correct?**

Yes, that's how the subpoena-triage skill in claude-for-legal's litigation-legal plugin lays things out. Claude writes the analysis to `triage.md`, then copies or links the subpoena into the same per-slug folder under the name `incoming.[ext]`:

```
~/.claude/plugins/config/claude-for-legal/litigation-legal/inbound/[slug]/triage.md
~/.claude/plugins/config/claude-for-legal/litigation-legal/inbound/[slug]/incoming.[ext]
```

Here `[slug]` is the short name for this inbound item, and the skill's argument hint includes `--slug=custom-slug` for a custom one. `[ext]` stands for the file extension. Because the skill allows either a copy or a link, `incoming.[ext]` is not always a duplicate of the original file.